**Is it the model change itself that's risky when a live conversation goes from Claude Haiku 4.5 to Claude Haiku 5.5?**

The switch is the safe part. Claude Haiku 5.5 reads `thinking` blocks from Claude Haiku 4.5, so the earlier reasoning carries over.

What changes is how history edits are treated. Claude Haiku 5.5 runs the preserved-thinking prefix check, which confirms that the conversation before a replayed thinking block hasn't changed, and Claude Haiku 4.5 doesn't run it. A harness that rewrites earlier content could be fine on Claude Haiku 4.5 and fail after the upgrade. Observed on 2026-10-14, an edited history on Claude Haiku 5.5 gave a 400 with `prefix_mismatch_behavior` set to `"error"`, a `prefix_binding_mismatch` drop with `"drop_block"`, and a `thinking_mismatch_allowed` entry with the field unset.